**Where to begin when a federated exchange is rejected**

Before decoding a token manually, a developer debugging Workload Identity Federation on Claude Platform wants three answers: which issuer and rule were evaluated, which JWT claims were examined, and which validation step rejected the attempt. The Claude Console shows all three for recent exchanges, and in most cases that is enough to skip manual claim checks. The place to find them is the authentication history page at https://platform.claude.com/keys/workload-identity?tab=history.